A vendor name is supposed to come from the business owner and never from Claude during onboarding to Anthropic's Small Business plugin. The owner's biggest day-to-day headaches are asked about first, ahead of any mention of a type of tool. Only afterward does Claude state a category, bookkeeping for example, and ask which product the owner already uses for it. Both rules appear in the happy-path pass criteria, the checklist for a standard first session of the smb-onboard skill.